Clinical and scientific workflows are a good match for the same capabilities that make Claude Code useful in software development, according to Anthropic. The company states this view in its description of an on-demand webinar about physicians who create their own clinical applications. That webinar is called "Claude Code for Healthcare: How Physicians Build with AI."